**`lockedEffortLevel` in Claude Code managed settings**

`lockedEffortLevel` is a key in Claude Code's managed settings, the settings that an organization's admins control. Claude Code 2.1.340, released on December 8, 2026, added it. The key gave admins a way to lock the effort level for their organization. To see whether an installation has reached that version, run:

```
claude --version
```